**Why `~/.claude/plugins` may hold links instead of plugin files**

Links in `~/.claude/plugins`, where you might expect a copied plugin, can come from the way the plugin was installed. In that case the real files were never moved, and they remain in the directory that a command printed. Claude Code behaves this way in link mode for a plugin from a marketplace `command` source, a source type that needs v2.1.229 of Claude Code or a later version.